# Note to a new operator: saving session files on our Compose host

You asked how to keep an agent's work when we take self-hosted Claude Managed Agents back to an older state. Begin by asking which operation is under way. A database restore endangers the `/workspace` files of sessions created since the backup. A redeploy of 0.16.x or earlier reaches further: any session that ran after the upgrade is at risk, however old it is.

Under Docker Compose, each session's `/workspace` is a volume called `<project>-ws-<session-id>`. This filter shows them:

```bash
docker volume ls --filter label=cma-server.workspace=true
```

For a restore, compare creation times with the backup. `docker volume inspect <name>` tells you when a volume was created.

Each session that you want to keep gets its own `.tar` file. Read the project and session ID off the volume name and fill them in:

```bash
project=<project>
session=<session-id>
docker volume inspect "$project-ws-$session" >/dev/null &&
docker run --rm --pull never --user 0 --entrypoint tar \
  --mount "type=volume,source=$project-ws-$session,target=/workspace,readonly" \
  "$project-sandbox" -C /workspace -cf - . > "workspace-$session.tar"
```

The container comes from the `<project>-sandbox` image and sees the volume read-only.

Afterward, list the archive with `tar -tf` and make sure that the files you expect are in it. Remember who produced the contents: an agent wrote them, so they are untrusted. Extract into an empty directory only. Never let `git` run in that directory, and bear in mind that the rule covers `git` started by an editor or by your shell prompt.